Sending the entire history for summarizing folds even the newest exchange into the summary, because the Claude API condenses all messages that a compaction request contains. Protecting recent turns means omitting them from that call. Submit the older turns alone, take the block that comes back, and rebuild the history with that block first and the omitted turns behind it. This omit-and-reattach technique is keep-tail compaction, available in beta on the Messages API.